Anthropic's webinar "Claude for Nonprofits: A Staff Guide to Making Claude Useful on Day One" covers connecting Claude to the tool that a nonprofit staff member's work lives in. It shows what changes once that tool is connected and how to make the connection. For staff who can't connect it yet, the webinar says what to ask their admin to switch on.